Zero data retention (ZDR) keeps a local session, meaning one that runs on a user's machine, out of the Compliance API session endpoints used by Claude Enterprise organizations. When ZDR is in effect for a local session, that session is excluded from list results. The retrieve endpoint returns 404 for it, and so does the messages endpoint.